**Handling a 404 on a message thread continue request**

Replay, the recovery for a message thread (beta, Claude Messages API), begins with a check: read `error.details.error_code` and proceed only if it is `thread_not_found`. A 404 for an unknown model is not a thread error. Once confirmed, send the application's own full copy of the conversation, together with `system` and `tools`, in a request containing:

```json
"thread": {"type": "create"}
```

Later turns continue from the `id` of that new response.